**Q: Every Claude model family, Fable included, comes with an AWS AI Factory wherever it's installed, right?**

A: Not quite. With Claude via AWS AI Factories, Anthropic's offering for running Claude in a customer's own data center on AWS-operated infrastructure, customers can build agents and applications with Claude Opus, Claude Sonnet, and Claude Haiku models. Claude Fable models are treated differently: Anthropic said access to them will vary by geography. A customer planning around Opus, Sonnet, or Haiku is working with the families Anthropic lists for building agents and applications, whereas a customer who wants Fable models has to account for location, since access to Fable depends on geography.